**Q: We have a `docker-compose.override.yml`, an egress file, and a custom project name. How do I set up my terminal for a self-hosted Claude Managed Agents restore?**

Export two variables in the terminal that you use for every `docker compose` command of the restore.

Because your stack uses extra Compose files, list every file in `COMPOSE_FILE`. The list includes `docker-compose.yml` itself and any `docker-compose.override.yml`, not only the extra file. A stack with just the base and egress files would run:

```bash
export COMPOSE_FILE=docker-compose.yml:docker-compose.egress.yml
```

Your list also needs the override file. Because the stack has a custom project name, export that name as `COMPOSE_PROJECT_NAME`. Each variable is needed only under its condition: extra Compose files for the first, a custom project name for the second.